Blackbaud's plugin for Claude accepts natural questions and returns live answers, according to its listing in the Claude marketplace on claude.com. The listing names two things that power those answers: Blackbaud's SKY API and Blackbaud's MCP integration. Its invitation to users is worded "Ask natural questions and get live answers," and it appears in a description of working with nonprofit data held in Blackbaud.